`secret_store.prefix` (`CMA_SECRET_STORE__PREFIX`) is the start of the name of every secret that a self-hosted Claude Managed Agents server creates in its secret manager. It's required whenever `secret_store.type` is set, and it has no default. The last character depends on the type. It must be `/` for `aws_secrets_manager` and `hashicorp_vault`, `-` or `_` for `gcp_secret_manager`, and `-` for `azure_key_vault`.

```yaml
secret_store:
  type: gcp_secret_manager
  prefix: cma_
  project: my-project
```